**Authentication in claude-tag-plugins**

The plugins in anthropics/claude-tag-plugins, which connect @claude (Claude Tag) to SaaS services, contain no auth setup instructions. Authentication is handled by the runtime, which injects credentials into outbound requests. The plugins do reference environment variables, including `$DD_API_KEY`, `$ATLASSIAN_API_TOKEN` and `$BQ_TOKEN`. Those variables exist only to keep requests well-formed, and they may hold placeholder values.